A front-end developer at a scheduling startup has five different corner roundings scattered through the booking widget he shows inside Claude. He wants a short, fixed scale to choose from instead.

His widget is an MCP App, an interactive interface within a Claude conversation, and the host client automatically supplies style variables that include six radius tokens. Each is a CSS custom property holding a border radius value:

* `border-radius-xs` is `4px`
* `border-radius-sm` is `6px`
* `border-radius-md` is `8px`
* `border-radius-lg` is `10px`
* `border-radius-xl` is `12px`
* `border-radius-full` is `9999px`

He maps each of his ad hoc values to the closest step and references it with `var()`:

```css
.button {
  border-radius: var(--border-radius-md);
}
```

That rule gives the button 8px corners. Using these tokens helps the app feel native to Claude.